**Update Bundle Plugins and ordering**

Update Bundle Plugins sets which plugins a Claude Tag Bundle holds, but it can't reorder them. Plugins that you keep remain in the order they already had. Added plugins, meaning those the Bundle didn't hold before, are placed after the kept ones in the order that you sent them. The endpoint is in the Claude Tag API, which is in beta and open only to Claude Enterprise organizations.